**`run` and `toolResult` inside a computer tool**

`run` and `toolResult` should not be called from inside a tool of a computer toolset driver, a `BetaAbstractComputerToolset20260801` subclass (beta) in the Anthropic TypeScript SDK. Called there, either one would wait on itself. When one tool needs what another tool does, it calls that tool's method directly on the driver.

```ts
// inside another tool's method, with screenshot() overridden on the same class
const shot = await this.screenshot();
```